"Retrieval Augmented Generation" (RAG) is the fifth module of the Claude Academy course "Claude with Google Cloud's Vertex AI". An introductory lesson comes first, followed by Text chunking strategies, Text embeddings, The full RAG flow and Implementing the RAG flow. The later lessons are BM25 lexical search, A Multi-index RAG pipeline, Reranking results and Contextual retrieval. A quiz completes the module.